**Where to learn `query()` and `ClaudeSDKClient` basics**

A developer new to the `claude_agent_sdk` Python package needs the fundamentals first: how to use `query()` and `ClaudeSDKClient`, how an agent works with basic tools such as WebSearch and Read, and how simple agent loops run and conversations are managed. In the Claude Cookbook's agent SDK tutorial series, as it stood on September 12, 2025, all of this material is gathered in the first of three notebooks. That notebook is number 00, the Research Agent.